A student's major, year and specific courses, best and weakest subjects, usual assignment types, and goals for this term and later all belong under one heading in the AI Fluency for Students self-reflection on Claude Academy. That heading is academic context. Students consider it before engaging with AI, along with two other areas: learning style and challenges, and AI experience and goals.